**Getting small-business skills to know your company**

Owners who want Claude's skills (task-specific instructions) to reflect their own industry, team size, priorities and preferred way of working can replace the generic starting defaults through a short interview. Claude asks about the work, the people and the current hardest problems, rewrites the defaults, and presents a file card whose **Save plugin** option adds the tailored version to the account. The interview begins with this prompt in a new conversation:

```
Customize the "small-business" plugin for me based on my company.
```

This is how the Small Business plugin (Pro, Max, Ultra, Team or Enterprise plan) is customized.